# How to write a long task prompt in Claude Code agent view

Agent view, opened with `claude agents`, starts background sessions from the dispatch input at the bottom of the screen. It is in research preview, so shortcuts may change.

1. **Type the task.** `Enter` dispatches it, so use `Shift+Enter` or `Ctrl+J` when you want a line break.
2. **Move to an editor for longer text.** `Ctrl+G` opens the prompt in your `$VISUAL` or `$EDITOR`.
3. **Add supporting material.** Paste an image to include a screenshot or diagram. Pasted text that runs past 800 characters or more than three lines shrinks to a `[Pasted text #N]` placeholder, which keeps the input on one line. Nothing is cut: the whole text goes out on dispatch. To read or edit it first, paste the same text a second time and the placeholder expands.
4. **Recover a slip.** `Ctrl+Y` brings back the text you last cleared, or removed with `Ctrl+K`, `Ctrl+U` or `Ctrl+W`. That text is gone once agent view exits.
5. **Dispatch.** Press `Enter`. A Haiku-class model writes a short label from your prompt as the session's name. Select the row and press `Ctrl+R` to rename it.

If you want a subagent to handle the task, press `Tab` while the input is still empty to browse all subagents. With text in the input, `Tab` applies the highlighted suggestion instead.

Some of these keys follow your own bindings. Shortcuts that have an action in the `Agents` context obey your `keybindings.json`. `Ctrl+G` obeys it too, but through the `chat:externalEditor` binding in the `Chat` context, so that is the binding to change for the editor key.